Permission outcomes matter to whichever worker serves custom tools, the tools your own code runs, from a self-hosted sandbox in Claude Managed Agents (beta). The prebuilt SDK worker acts on the permission outcome of every custom tool call, though only certain SDK versions have this behavior. A worker that you write yourself should be built to do likewise and act on the outcome of each call.